**Q: What headings does the CLAUDE.md template have in the memory-management skill of Anthropic's productivity plugin?**

The working-memory template has five sections: Me, People, Terms, Projects and Preferences. Me is one line giving your name, role, team and a sentence about what you do. People, Terms and Projects are tables, and each ends with a pointer to the fuller files in the `memory/` directory:

```markdown
→ Full list: memory/glossary.md, profiles: memory/people/
→ Full glossary: memory/glossary.md
→ Details: memory/projects/
```

These three lines close the People, Terms and Projects tables respectively. Preferences is a bulleted list, with sample entries such as "Async-first, Slack over email". The template appears in the anthropics/knowledge-work-plugins repository.